**Billing for advisor calls in Claude Code**

The advisor, Claude Code's deprecated tool for consulting a second model, reads the conversation on each call, so it consumes tokens at the advisor model's rates on top of the main model's usage. Billing depends on the account type:

* **API billing**: advisor tokens are charged at the advisor model's input and output rates.
* **Subscription plans**: advisor usage counts toward the plan's usage limits. The exception is a Fable advisor, which bills to usage credits on plans where Fable usage does.